"How do I get the bars to run sideways, with dollar figures printed on them?" asks an associate showing a company's sales by region. The fsi-strip-profile skill in Anthropic's anthropics/financial-services repository (investment-banking plugin) matches geographic breakdowns to a horizontal bar chart, and its example in PptxGenJS, the JavaScript slide library, shows the settings. The chart type is `pptx.charts.BAR`, and the option `barDir: 'bar'` makes it horizontal. `showValue: true` puts values on the bars, and `dataLabelFormatCode: '$#,##0.0B'` formats them.

```javascript
slide.addChart(pptx.charts.BAR, [{
  name: 'FY2024 Revenue by Region',
  labels: ['North America', 'EMEA', 'China', 'APLA'],
  values: [21.4, 13.6, 7.6, 6.7]
}], {
  x: 5.0, y: 4.1, w: 4.5, h: 3.0,
  barDir: 'bar', chartColors: ['FF6B35'], showValue: true,
  dataLabelFormatCode: '$#,##0.0B'
});
```

The figures are the skill's sample data.